`scaffold-agent-tests` is a skill in Kane CLI Agent Tests, a Claude marketplace plugin. It is meant to be used only when the user asks to set up, scaffold, plan or write agent tests, end-to-end tests or Kane tests for the app in the repository. Its description gives "set up agent tests for this app" as a sample request. The skill begins by reading the repo.